**Scripts in a Claude skill**

Scripts are executable code files inside a Claude skill that Claude can run to handle complex operations more reliably than instructions alone. When you create a skill through conversation with Claude, you don't need to write them yourself. As you describe tasks that need scripts, Claude recognizes them and creates the code automatically.